The static `with` constructor is the recommended way to initialize value objects, such as `Base64ImageSource`, in the Anthropic PHP SDK for the Claude API. It takes named parameters. In the first line below, `...` stands for the remaining named arguments. The SDK also provides builders, shown in the second line, which start from a new instance and call a method such as `withData`.

```php
Base64ImageSource::with(data: 'U3RhaW5sZXNzIHJvY2tz', ...)

(new Base64ImageSource())->withData('U3RhaW5sZXNzIHJvY2tz')
```